A developer building a tool that updates recipe files for a cookbook publisher wants Claude to make the edits itself. Before she commits, she needs to know whether letting Claude edit files carries a separate fee.

The text editor tool for Claude is billed like other tools on Claude Platform: she pays the normal input and output token prices of whichever model she calls. On top of those base tokens, the tool needs a fixed number of extra input tokens. For `text_editor_20250728`, that amount is 974 tokens on Claude 4.7 and later models and on Claude Mythos Preview. On Claude 4.6 and earlier models it is 745 tokens.

If her app runs on Claude Opus 4.8, she should budget 974 additional input tokens for the tool. On Claude Sonnet 4.6, the figure to budget is 745.